`/install-github-app`, the `/mcp` settings list, and MCP authentication actions began working in Claude Code background sessions in v2.1.213, on the condition that a terminal is attached. A background session is a conversation that can keep running with no terminal. With nobody attached, that release still refused the three, showing a message that told you to attach and run the command again. From v2.1.208 through v2.1.212, they were refused even with a terminal attached.